**Q: With `path_prefix = "/notes/"` on `anthropic_beta_bedrock_memories`, I expect `/notes-archive/todo.md` to be left out. Do I have that right?**

You do. In the Anthropic Terraform provider's `anthropic_beta_bedrock_memories` data source, `path_prefix` returns only memories whose path starts with the prefix, and it matches whole path segments. The prefix `/notes/` matches `/notes/todo.md` but does not match `/notes-archive/todo.md`. The prefix must also end with `/`, so write `/notes/` and keep the trailing slash. The argument is optional, and omitting it lists the whole memory store.

```hcl
data "anthropic_beta_bedrock_memories" "notes" {
  memory_store_id = "memstore_..."
  path_prefix     = "/notes/"
}
```